**Our lab keeps its pathology images in Concentriq LS, and a colleague mentioned hooking it up to Claude. What would Claude actually be able to do once it's connected?**

According to the Concentriq LS plugin's listing in the Claude marketplace, the connection lets Claude do four kinds of work. It can search repositories, folders, and cases. It can view images. It can create annotations. And it can read AI analysis results. In the listing's own words: "Connect Claude to Concentriq LS to search repositories, folders, and cases, view images, create annotations, and read AI analysis results." So a user could have Claude locate a case, look at an image from it, add an annotation, and then read the AI analysis results. The listing adds that the plugin respects the user's existing Concentriq permissions while doing this.